`support-agent` is the name given to the locked-down environment below, created with the Python SDK for Claude Managed Agents (beta):

```python
environment = client.beta.environments.create(
    name="support-agent",
    config={
        "type": "cloud",
        "networking": {
            "type": "limited",
            "allowed_hosts": ["help.example.com"],
        },
    },
)
```

It is a cloud environment with `limited` networking and exactly one allowed host, `help.example.com`. That host is the help center, which the agent reads through the `web_fetch` tool. The agent also looks up orders, yet no order system appears in the list, since your application performs that lookup and it needs no host entry.